**A sales table pasted into every request**

An analytics assistant on the Claude API might paste a large table of sales rows into each prompt, though a typical question concerns a small part of it. All those rows, when uncached, are input that delays the first token. An alternative is to keep the data as a file that Claude queries in a sandbox, which is what code execution provides. Savings are not certain, because an extra call or new tokens can appear, and an eval should confirm the gain.